**Q: I assumed Claude's documents always come out in one default look. Is there any way to get a travel itinerary that looks professionally designed?**

The default formatting is not fixed, and the wording of your request changes it. Phrasing such as "Design this like something a high-end travel agency" or "Make this look like a magazine itinerary" triggers premium design. With that kind of instruction, Claude uses sophisticated typography, professional color systems and a polished layout instead of its default formatting. Add one of those phrases to your request when you ask Claude for the travel itinerary document.